**Q: A button on our staging site fails silently. Could Claude check the failing request and any logged errors through the browser use tool?**

Yes, once you enable two diagnostic members of `browser_toolset_20260801` that are off by default:

```json
{
  "type": "browser_toolset_20260801",
  "configs": {
    "read_network": { "enabled": true },
    "read_console": { "enabled": true }
  }
}
```

`read_network` lists the tab's requests with method, URL, status, MIME type, and timing. `read_console` lists its log, warning, and error lines. Your executor returns one line per entry for both, and each read covers only what accumulated in that tab since the last read, so entries already returned aren't sent again.